**Q: I'm reading through the end-to-end results in the Claude Cookbook RAG guide. Lots of answers are worded nothing like the reference and still pass. So what makes one fail?**

The judge grades on substance. In the recorded run of "Retrieval augmented generation" (July 2, 2024), Claude 3.5 Sonnet marked a generated answer correct when its meaning matched the reference answer. Different wording was accepted, and so was extra detail, provided that it didn't contradict the reference.

An answer failed when it omitted critical information or gave a substantively different step. One answer about Amazon Bedrock setup was marked incorrect for leaving out installing and configuring the AWS CLI. Another, about preparing a classification evaluation, failed because it gave "build a strong input prompt" where the reference said to consult Anthropic's guide to developing test cases.